**Interface specification: a session search form backed by the Compliance API**

The form lets an administrator search remote sessions, which are sessions that run in the cloud. It calls `GET /v1/compliance/apps/sessions/remote` in Claude Platform's Compliance API. The rules below either prevent a 400 `invalid_request_error` or explain one.

**Field behavior**

1. Adding a project (`project_ids[]`) disables the user field (`user_ids[]`), because the API refuses the two together.
2. While a project is selected, the organization field (`organization_ids[]`) is required and holds a single value.
3. Sorting by recent activity (`order_by=updated_at`) makes a start time mandatory, sent as `updated_at.gte` or `updated_at.gt`. Entering that start time selects this sort, since `updated_at` filters need it.
4. Under this sort, every other filter except the organization is disabled. No end-time field appears, as `updated_at.lt` and `updated_at.lte` are not available.

**Errors the form explains after submission**

| API message begins with | Text shown to the administrator |
| --- | --- |
| `project_ids[] holds a value that is not a valid project id.` | One entry is not a valid project ID. |
| `project_ids[] does not take this kind of project yet.` | This is a classic project. Only projects in the new projects experience can be filtered. |
| `The projects in project_ids[] have too many sessions` | Together these projects exceed 5,000 sessions. Remove some. |

With one project selected, nothing can be removed, and the API's message advises listing without `project_ids[]`.

**Fallback search**

For a classic project or an oversized selection, the form offers to list sessions without the project filter and keep those whose `claude_project_id` matches. The results carry a notice that they may be incomplete, because the unfiltered list leaves out some sessions.